Technicians in a repair shop ask a tablet app for troubleshooting steps while a washing machine sits open in front of them. The app's prompt already produces good answers through the Claude API, but the wait is long enough that the developer added a rotating "tip of the day" to fill it.

There are three main ways to reduce Claude's response latency, the time taken to process a prompt and generate output:

1. **Choose the right model.** For speed-critical applications, Claude Haiku 5.5 offers the fastest response times while maintaining high intelligence.
2. **Minimize tokens.** A shorter prompt and a shorter expected answer leave less to process and generate.
3. **Stream the response.** The model begins sending text before the output is complete, which improves perceived responsiveness.

Because the prompt already works well, this is the right moment to try them.